The opening request of a Claude API conversation has no prior message to point at, yet cache diagnostics in Java still sets a previous message id on it. The value is null, and the Anthropic Java SDK needs it typed as a string. Writing a plain `null` leaves the `previousMessageId` call ambiguous. On the non-beta `client.messages()` endpoint, the working version builds a `DiagnosticsParam` with the cast in place:

```java
.diagnostics(DiagnosticsParam.builder().previousMessageId((String) null).build())
```